A platform engineer at a logistics company had been asked to give an internal AI assistant real access to company systems, and she wanted to hear how a company that builds such systems protects its own before she did it. Anthropic's webinar "How Anthropic secures its agents" fit that need. It was scheduled for January 20, 2027, from 11:00 AM to 12:00 PM PT, with John Lopus and Liam Plambeck as speakers. The session was to show how Anthropic secures agents in two places, its products and its own engineering, and then turn that practice into concrete steps that attendees could apply to their own agents. For the engineer, the second half mattered most, because it was meant to translate Anthropic's approach into actions for her team.